**Q: We already manage Claude Code plugins across the company. Now people are talking about mods. Is that a whole separate system I have to administer from scratch?**

No. A Claude Code mod is a plugin, one that runs code inside Claude Code, so the ways you manage plugins for your organization also apply to a plugin that holds a mod. That includes auditing which plugins load across your fleet, setting update policy to decide when a reviewed plugin can update, seeding containers and CI, and hosting a marketplace of mods your users may install.

If you deploy managed settings that allow only your organization's mods, using the `allowManagedModsOnly` option, and you also want to limit which marketplaces users can add, combine those settings with your marketplace restrictions.